The dollar size of a gap between a TRES Finance balance and a DeBank balance is the absolute difference in amounts multiplied by DeBank's price for the token, and each side's fiat value uses that same price. For a DeFi position token, the TRES side is the aggregated amount:

```python
price = debank_asset_token['price']
tres_fiat = tres_aggregated_amount * price
debank_fiat = debank_amount * price
delta_fiat = abs(tres_aggregated_amount - debank_amount) * price
```

Regular tokens follow identical arithmetic with `tres_amount` and `debank_token['price']`. These calculations are specified by the `tres-asset-balance-validation` skill of the TRES Finance plugin for Claude Code.